CLAUDE.md, the file of team context that Claude Code reads at the start of every session, belongs in Git at the root of the repo. Checking it in there has two effects. The whole team shares a single version of the file, and any change to it gets reviewed in the same way that code does.